`httpHookAllowedEnvVars`, the Claude Code setting that limits which environment variables HTTP hooks can insert into request headers, covers different hooks depending on where it is placed. In managed settings it covers the hooks your organization deploys. In any settings file (user, project, local, or managed) it covers other hooks. When several files set it, their arrays are merged.